Google Drive and Slack are reachable by Claude from the web, the desktop app, and the mobile app, while device-specific apps like Maps and iMessage can be linked when Claude is used on mobile. The web-based links are examples of what Anthropic calls connectors, the mechanism that lets Claude work with tools like apps and databases.